A school librarian, Devendra, built a checkout spreadsheet that student volunteers use every afternoon. It does its job, yet new volunteers move through it slowly, ask what the columns mean and sometimes type in the wrong cell. He doesn't need a replacement. He needs the working version improved, along with a frank opinion of it.

What If the Refiner Built This, a Claude marketplace plugin by Lex from SigmaStudioz, is aimed at this case. Its listing states the purpose as making "something that already works quicker, clearer and harder to get wrong for the person who uses it." Here that person is the volunteer at the desk. The plugin also gives a plain-verdict review, and the listing attaches a condition to it: the review comes when the user asks to have the Refiner take a look. Devendra would add the plugin to Claude and make that request about his spreadsheet.